**I assumed a schedule made with the Goony plugin lives only inside the Claude conversation, so I'd need to open the chat each time I want to see it. Is that so?**

No, the plan is visible outside the chat as well. Goony is a weekly planner plugin in the Claude marketplace, and its listing states that everything also shows up on goonyai.com, on your phone or laptop. The planning itself happens in conversation: you describe your week to Claude and Goony builds the schedule. Once that's done, the tasks, fixed events and study sessions that Goony has planned appear on goonyai.com too, so you can look at your week there from either kind of device.